"Which edit caused this result?" and "Was that idea already attempted?" are questions that should have answers at any point while a Claude-powered app is being improved against a fixed eval. Answering the first takes a known link between each change and its effect. Answering the second takes a clean record of everything tried so far. The hill-climbing workflow behind `/claude-api hillclimb` treats both as part of the discipline that decides whether the loop works.